Directors and partners, not junior staff, proved to be the heaviest users of Claude at one European data and AI company. The explanation given is that agents took on the assembly work, which concentrated the value in client strategy, advisory, and direction, the areas where senior expertise counts most. The finding comes from Anthropic's case study of JAKALA, which is headquartered in Milan and has deployed Claude Enterprise to more than 3,000 employees.